If a measured score or cost lands outside the range that the optimizer expected, the next round's ranges in a Claude cost search should move toward the evidence and get wider. That correction works only when expectations were written down beforehand: for each configuration cell, a point estimate plus an 80% interval, covering score as well as cost. The practice is known as making the optimizer predict before it measures.